**An exit that costs the comment for good**

Permanent loss of a comment that nobody in the organization can read, plus the end of an attestation still in effect, is what it costs to remove the hidden-comment refusal yourself in claude.ai. The Anthropic account team should hear from you before you accept those costs. The step in question is **Clear attestation** on the Security posture page, which ends the refusal for a comment that the organization cannot see.